**Q: My code requests a brand-new managed identity token right before every exchange with Anthropic, yet I still get 401s. Shouldn't asking again give me a fresh token?**

Asking again doesn't help. Azure issues managed identity tokens with up to 24 hours between `iat` (issued at) and `exp` (expiry), caches each resource's token for that window, and offers no means of forcing an early refresh.

An Anthropic federation issuer left at its 1-hour default rejects those tokens. The Workload Identity Federation exchange then fails with an opaque `401` `authentication_error` whose message is `Authentication failed`. The fix belongs on the issuer: set `max_jwt_lifetime_seconds` to `86400`. Keep in mind that this also extends the period in which a leaked Microsoft Entra token can be exchanged.